Human grading, as the Claude Cookbook recipe "Building evals" (March 3, 2024) presents it, is one way to score an eval made of open-ended questions. A person reads the answer that Claude generated, compares it with the golden answer (the reference for that question) and assigns a score. The recipe turns to it for questions like those put to a general-purpose chat assistant, because the answers can vary and code cannot grade them.